A designer had Claude produce a rough screen layout for one feedback session. The session is over, the decisions are made, and she feels vaguely guilty that nobody is updating the file.

By the Claude Code team's comparison, published in Kevin Martin's December 16, 2026 claude.com article, her file is an ephemeral artifact and needs no upkeep. An artifact is anything Claude makes for you. An ephemeral one supports one moment, like a meeting or review. It is opened by you and a few others, for that point in time. Its data is a snapshot, its upkeep is none, and it ends when someone has acted on it. The team's examples are a meeting brief or page, a rollout timeline, a review brief, and a mockup.

Her layout is a mockup, and the group has already acted on it, so its job is finished.